After one Terraform configuration creates a workspace with the Anthropic provider (beta), the follow-up configuration needs a credential acting in it. Two routes supply one. The workspace-creating configuration can define a federation rule for the workspace, provided it also puts the rule's service account in the workspace through an `anthropic_workspace_service_account` resource. Otherwise, a new login profile from the `ant` CLI works:

```bash
ant auth login --profile <new name> --workspace-id <id>
```